**We have old API keys and shared service passwords scattered everywhere, and honestly the cleanup feels endless. Why does it matter, and what's step one?**

Anthropic's guidance "Preparing your security program for AI-accelerated offense" warns that static API keys, embedded credentials and shared service-account passwords are among the first things an attacker with model-assisted code analysis will find. Its recommendation is to replace long-lived secrets with short-lived, narrowly scoped tokens issued by an identity provider. The suggested first move is small: take the single most widely shared credential, move it into a managed secrets store, and rotate it. Every major cloud has such a store, and Anthropic describes that one migration as a useful forcing function for the rest.